A developer at a property-management startup is about to check new-user registration through the company's Claude connector. She plans to use her work Claude account on the Team plan, whose email address already has an account in the product, in her everyday browser.

Each part of that setup weakens a test of sign-up from your connector, the beta feature where Claude offers **Continue with Claude** to people adding a connector. The test requires:

- A Claude account that can add connectors, preferably on a Free, Pro, Max, or Ultra plan. On a Team or Enterprise plan, the test might be blocked or might add the connector for the whole organization.
- No account in the product with that Claude account's email address, so that the test creates a new one.
- A browser that isn't logged in to the product.

A personal Pro account with an unused address fits.